**Defining subagents in code and choosing the main-thread agent**

Subagents can be declared directly in TypeScript when calling the Agent SDK's `query()`: build a record whose keys are names and whose values are `AgentDefinition` objects, then pass it as `agents`. Running the main thread as a particular agent is a separate choice, made by name. That name has to match a definition that exists in settings or in the same `agents` record. The singular option `agent` holds it.